Destructive operations and hard-to-reverse operations are two separate categories in the autonomy-and-safety sample prompt for Claude Opus 4.6, a prompt that has the model ask the user before risky steps. Both categories warrant confirmation, and each comes with three examples:

```text
- Destructive operations: deleting files or branches, dropping database tables, rm -rf
- Hard to reverse operations: git push --force, git reset --hard, amending published commits
```

The destructive line covers removal of files, branches and tables, while the hard-to-reverse line lists git actions.